**Monday morning, every fresh event in our Access Transparency check failed with exit 1: the inclusion proof doesn't match the root hash. Have we been tampered with?**

Check your binary first. `axt-verify`, Anthropic's open-source verifier for the beta transparency log, exits `1` when a served event's inclusion proof doesn't reproduce the signed root hash. A release that can't rebuild a leaf version (the field set a log entry commits to) fails every event carrying that version, which looks exactly like this.

If you aren't on the newest release, copy the state file, keep that copy plus the output, and run the newest release against the original `--state` file. The failures should clear. If you were already current, or they remain after upgrading, it is a security finding: report it to your Anthropic account representative or Anthropic support.